While porting a sheet-music shop's catalogue tool to Go, a developer prepares a small lookup table of media types and source type names. She expects to fill these in each time the tool sends Claude a publisher's PDF price list or a plain-text note, and she worries about misspelling one.

The table can be deleted. With the Anthropic Go SDK, a document block (the piece of a Claude API message that holds a document) is built by `anthropic.NewDocumentBlock`, and the `MediaType` and `Type` values are auto-set. The code supplies only the content field of the source struct, either `Data` or `URL`:

```go
priceList := anthropic.NewDocumentBlock(anthropic.URLPDFSourceParam{URL: "https://..."})
note := anthropic.NewDocumentBlock(anthropic.PlainTextSourceParam{Data: noteText})
```

A local PDF works the same way through `anthropic.Base64PDFSourceParam{Data: b64}`, where `b64` is the base64-encoded file.